**Compliance API status controls Claude Tag events**

The Compliance API determines whether Claude Tag changes are written to the Activity Feed. While it is on for the organization, changes are recorded. The feed holds nothing for a change made before the Compliance API was first turned on, and nothing for a change made during a stretch when it is off. This applies to edits in claude.ai and to the beta Claude Tag API for Claude Enterprise organizations.